For creating, updating or duplicating a page in a Notion workspace connected to Claude, the relevant tool names are `notion-create-pages`, `notion-update-page` and `notion-duplicate-page`. Comments have two tools of their own, `notion-create-comment` and `notion-get-comments`. All five are among the 24 tools listed for the Notion connector on its page in the Claude marketplace.